Async tools in Claude Managed Agents change what waits when a tool call evaluates to `ask`, the outcome that requires a client's allow-or-deny decision. Ordinarily the session goes idle until the client sends `user.tool_confirmation`. With async tools, only that call waits for the confirmation, and the `session.status_idle` event might not come at all.